**Does it matter for billing whether a tool runs on my machine or on Anthropic's?**

It does. Client-side tools are the ones that your application runs, such as functions you define or the Anthropic-schema `bash` and `text_editor` tools. A Claude API request that uses them is priced the same as any other request: total input tokens sent to the model, including the `tools` parameter, plus the output tokens generated. Server-side tools run on Anthropic's infrastructure and include `web_search`, `web_fetch`, `code_execution` and `tool_search`. Requests with these tools pay for the same input and output tokens, and the tools can add usage-based charges on top, depending on their specific usage. Web search, for instance, charges per search performed.